The `k12-lesson-differentiation` skill, included with Claude for Teachers, accepts read-aloud or partner reading permission as a below-level scaffold in English language arts. The permission is teacher-side and is not embedded in the worksheet. The skill considers it appropriate as an access bridge for students with decoding gaps who are receiving phonics intervention separately, and it warns that the permission is "not a substitute for that intervention."